`irm is not recognized` and `The token '&&' is not a valid statement separator` are Claude Code install errors that are fixed by using the right install command for the shell in use. A second pair of messages has a more specific remedy: for `'bash' is not recognized as the name of a cmdlet` or `A parameter cannot be found that matches parameter name 'fsSL'`, run the Windows installer command.